**Handling exported Claude for M365 data**

Exported copies of Claude for M365 data, on Windows and macOS alike, belong off the device and outside the user's profile, and they are to be treated as a secret. When the device is going to another person, first confirm that the off-device copy holds every folder you copied. Then delete any folders that undoing a store swap moved out, and the output folder if it is on the device. The add-in's own storage can hold credentials, and it stays until you remove the user's operating system profile or wipe the device.